**How much of a delegate agent's work shows up in the terminal?**

*I run a multiagent Claude Managed Agents session where one agent hands tasks to others. In `ant beta:sessions connect` I can see messages going to and from those agents, so am I seeing everything?*

Not everything. The terminal view follows one thread, the session's primary thread. The messages you noticed belong to it: the primary thread includes the exchanges between the agent that the session runs and the agents it delegates to. The session's other threads aren't followed in the terminal.

For all threads, open the Claude Console's session viewer in your browser by adding `--web`:

```bash
ant beta:sessions connect sesn_011CZkZAtmR3yMPDzynEDxu7 --web
```

Either mode needs `ant` CLI version 1.32.0 or later.